**Decision guide: what does this Claude API tool block need from me?**

Claude API tools fall into two groups. Client tools run in your code and produce `tool_use` blocks. Server tools, including web search and web fetch, run on Anthropic's side and share the `server_tool_use` block, `pause_turn` continuation, mixed server and client turns, domain filtering, and Zero Data Retention (ZDR) eligibility. Work through these cases for each response.

**A `server_tool_use` block has its result in the same response.** The call is finished and needs nothing. The API ran it internally, and the result block, for instance `web_search_tool_result`, comes after the call and refers to it through `tool_use_id`. You write no `tool_result` for a server call.

**A `server_tool_use` block has no result, a client `tool_use` block sits beside it, and `stop_reason` is `"tool_use"`.** Claude called a server tool in parallel with a client tool, either one you defined or an Anthropic-schema tool such as Bash. The API returned immediately and left the server tool unrun. Nothing else flags this state, so the missing result for that `id` is the test. Apply the same check to `mcp_tool_use` blocks from the MCP connector. Run your client tools and return their results.

**The client `tool_use` block has a `caller` field naming a `code_execution` block.** This is programmatic tool calling, where code inside the `code_execution` tool makes the call instead of Claude doing so directly. That code has started and is paused. Send the `tool_result` blocks along with the `id` from the response's `container` field, and execution resumes. Expect the `code_execution` result only when the code finishes, possibly after several rounds of tool results.